**Q: I remember Anthropic recommending a few dozen simple tasks as a starting eval set. Is that advice still good?**

Yes. "Demystifying evals for AI agents" says that 20 to 50 simple tasks drawn from real failures is a great start, and Anthropic's December 14, 2026 article "Don't let infrastructure slow down your agent build" says that still holds.

The article adds a complication. As models have improved, production agents have become more complex, and so have their test cases. An expert can't write a strong test case without realistic data, which is often unavailable. A representative sample is hard to assemble, and the operations team has to label cases by hand. That work competes with running the business, so it gets postponed and the agent waits to be evaluated.